A product lead at a fitness startup plans Zoom sign-in for a phone app, a browser app, a desktop app and a backend service. She asks which of them need extra protection because they run where a secret cannot stay hidden.

The protection is PKCE (Proof Key for Code Exchange), meant for public clients, which are apps that can't securely store secrets. The zoom-oauth skill of the partner-built Zoom plugin in anthropics/knowledge-work-plugins says mobile apps should use it because they can't securely store the client secret. Single page apps should use it because their JavaScript is visible to users, and desktop apps because the binary can be decompiled. Client-side Meeting SDK apps should use it as well, since they run on the user's device. For her backend server PKCE is optional, because a server can keep secrets, but the skill notes that it adds security there too.